`.claude/CLAUDE.md` is the file in Anthropic's StockPilot workshop materials (the `agent-decomposition/` folder of anthropics/cwc-workshops) that instructs Claude Code on how to assist participants. It tells Claude Code to "explain-then-edit", meaning that it makes the change a participant asks for but presents its reasoning first. The workshop includes Claude Code to help people iterate and, especially, to learn while they work.